**I'm new to Zoom development and I'm putting video into a Mac app. I think the SDK key comes from the Zoom Marketplace, on my app's credentials page. Is that right?**

Yes. The macOS Video SDK reference in the partner-built Zoom plugin for Claude (GitHub repository anthropics/knowledge-work-plugins) gives the location as Zoom Marketplace -> Video SDK app -> App Credentials. The key goes in the environment variable `ZOOM_VIDEO_SDK_KEY`, which the reference marks as required and describes as used for the "Video SDK app credential pair". The same App Credentials location is where you find the value for `ZOOM_VIDEO_SDK_SECRET`, a variable that is also required but on the server only.